`client.beta().sessions().threads().events()` reads the events of a single thread in a Managed Agents session. This beta accessor of the Anthropic Rust SDK has two methods, `list` and `stream`, and it has no `send` method. Awaiting `list`, which calls `GET /v1/sessions/{session_id}/threads/{thread_id}/events`, returns `Page<BetaManagedAgentsSessionEvent>`. Awaiting `stream` returns `EventStream<BetaManagedAgentsStreamSessionThreadEvents>` instead of a page.

```rust
// list_params: EventListParams
client.beta().sessions().threads().events().list(list_params).await
// stream_params: EventStreamParams
client.beta().sessions().threads().events().stream(stream_params).await
```